`refresh`, nested in the `auth` of an `mcp_oauth` vault credential in Claude Managed Agents (beta), makes Anthropic refresh the OAuth 2.0 access token for you when it expires. This Python fragment shows the block for Slack:

```python
"refresh": {
    "token_endpoint": "https://slack.com/api/oauth.v2.user.access",
    "client_id": "1234567890.0987654321",
    "scope": "channels:read chat:write",
    "refresh_token": "xoxe-1-...",
    "token_endpoint_auth": {
        "type": "client_secret_post",
        "client_secret": "abc123...",
    },
},
```

All refresh requests are sent to `refresh.token_endpoint`. It has to be the token endpoint of the OAuth flow that issued the refresh token, and it cannot be changed after the credential is created.